**Q: I assumed that changing state always forces another iteration. My C# tool runner just ended after I pushed a message on the final reply. Is that a bug?**

No, that is how the beta tool runner in Anthropic's C# SDK behaves. The runner, which automates the tool-calling loop against the Claude Messages API, looks at each response's stop reason, the value that says why Claude stopped generating. It exits on every stop reason except three: `tool_use`, `pause_turn` and `compaction`. A call to `SetParams()` or `PushMessages()` does not override that exit.

So change the runner's state only on turns whose stop reason is `tool_use`. A guard at the top of the loop body handles it:

```csharp
await foreach (var message in runner)
{
    if (message.StopReason != "tool_use")
    {
        continue;
    }

    // Change state here.
}
```